An agent's amount of context affects how much latency it can save by not resending its history. Anthropic says that agents carrying more context can see a larger reduction in time to first token, meaning the delay before Claude begins its response. The claim concerns the Messages API feature that transmits only new messages on each turn, which Anthropic named message threads.